To request the server maximum for truncation when reading a session transcript from the Compliance API, pass `-1`; to set a specific size, pass a positive number of bytes. Passing `0` gets a 400 `invalid_request_error`. The rule holds for local sessions (on users' machines) at `GET /v1/compliance/apps/sessions/local/{session_id}/messages` and for remote sessions (in the cloud) at `GET /v1/compliance/apps/sessions/remote/{session_id}/messages`. The two Claude Platform query parameters validated this way are `tool_use_input_max_bytes` and `tool_result_max_bytes`.